The MCP Server Card Working Group meets every week in a Working Session that lasts 60 minutes. The session is used for technical discussion and for reviewing proposals. This Model Context Protocol group, which defines Server Cards and how clients discover them, also has a channel on Discord named #server-card-wg.